**Q: Quick check on Anthropic's product-management plugin: Intercom handles customer feedback and Fireflies handles meetings, correct?**

Correct on both. The product-management plugin in Anthropic's knowledge-work-plugins repository includes an MCP connection, a link to an outside tool, for each of them.

Intercom fills the user feedback category. According to the plugin's README, it provides support tickets, feature requests, and user conversations. Fireflies fills the meeting transcription category, where it provides meeting notes and discussion context.

Meeting notes also appear under a second connection, because the README lists them among the things that Notion, the plugin's knowledge base, is used for. Intercom and Fireflies are each the only tool that the README names in their category, and alternatives are listed in the plugin's CONNECTORS.md file.